**`last_revoked_reason.type` and the connection status**

`last_revoked_reason.type` explains why a linked billing connection ended (Claude Platform OAuth, beta). It is part of the connection status, and it applies when that status reads `disconnected` and the profile appears as **Unlinked** on your User profiles page. A status of `not_connected` is different: the customer hasn't linked through this app. A link made only through another of your apps, such as a separate test app, doesn't count. Both statuses explain a 403 `user_profile_billing_not_authorized`, and under both, requests can bill only you, through `bill_to: "self"`, until the customer links through this app.